`/ip-legal:portfolio --update` is Mode 4 of the portfolio skill in the ip-legal plugin of Anthropic's claude-for-legal repository, and it includes a consequential-action gate. Before recording that a maintenance filing or fee payment was made, Claude reads `## Who's using this` in `~/.claude/plugins/config/claude-for-legal/ip-legal/CLAUDE.md`. If the Role there is Non-lawyer, Claude asks whether the user has confirmed the filing with the attorney or foreign associate who actually made it, or with USPTO TSDR, WIPO Madrid Monitor or the relevant registry.